**Three defenses against junk MCP server listings**

Keeping junk out of a public catalog of Model Context Protocol (MCP) servers involves more than one control. Publishers have to prove that they own the namespace they publish under, free-form text has to fit strict length caps and pass regex validation, and maintainers can pull spam or malicious entries by hand. Those three measures are the anti-spam mechanisms of the MCP Registry, which is still in preview, and they go by the names namespace authentication requirements, character limits and validation, and manual takedown.